A platform engineer at a game studio registered an OAuth client with `http://localhost:8400/callback` as the address to return to after sign-in. He now wants to use that client for a managed MCP server in Claude Desktop, whose usual redirect URI is `http://127.0.0.1:53280/callback`.

**Callback host** and **Callback port** cover the mismatch. Set them when the registered redirect URI uses `localhost` or a port other than `53280`, and take both values from that registration. With **OAuth** set to **Bring your own client** in the Enterprise Admin Console, he enters `localhost` in **Callback host** and `8400` in **Callback port**.

His studio's other server signs in through Microsoft Entra ID. Entra accepts any loopback port, so both fields stay empty on that entry.